**Delete File on Microsoft Foundry**

Delete File, the Claude API endpoint that removes a file by ID, is called on Microsoft Foundry at a host built from the Foundry resource name. The path starts with an `/anthropic` prefix ahead of `/v1/files/$FILE_ID`, and the key is sent in a header named `api-key`.

```bash
curl https://$ANTHROPIC_FOUNDRY_RESOURCE.services.ai.azure.com/anthropic/v1/files/$FILE_ID \
    -X DELETE \
    -H 'anthropic-version: 2026-10-21' \
    -H "api-key: $ANTHROPIC_FOUNDRY_API_KEY"
```